**Preparing `allowedWorkspaceFolders` before the configuration change**

`allowedWorkspaceFolders` should cover the folders holding users' work, without listing a home folder, before Claude Desktop is switched from a cloud provider to Claude Enterprise. The list needs the Claude files folder, which is `~/Claude` by default or `~/Documents/Claude` on older installs. Claude (third-party), the app on the cloud provider, shows it in **Settings > Desktop app** under **Storage folder**. If it isn't covered, sessions open without the project folders inside it. When the only entry uses a variable such as `%OneDriveCommercial%` that is unset when Claude starts, Claude allows no folder and the migration treats every folder as outside the list.